**Chatting with existing Managed Agents from Claude Desktop, Claude Code or claude.ai**

Someone whose workspace already holds Claude Managed Agents may want to start those agents and talk to them from Claude Desktop, Claude Code or claude.ai, using them the way those clients use tools. A thin server that speaks MCP, the Model Context Protocol, and wraps the Managed Agents Sessions API makes this possible. Anthropic publishes one in its anthropics/claude-quickstarts repository on GitHub, in the folder `managed-agents/mcp-server-typescript`, under the title "MCP server (TypeScript) × Claude Managed Agents".